At a wind-farm maintenance company, a developer is handed a Claude Enterprise key that seems to have every permission her reporting tool needs, yet the tool cannot read activity, chats or settings.

The first thing to check is whether the Compliance API is on. Its scopes on an Enterprise Admin API key work only while it is, no matter which ones were selected. There are four:

- `read:compliance_activities` reads the Activity Feed.
- `read:compliance_user_data` reads user content and records, such as chats, files and session transcripts.
- `read:compliance_org_data` reads organization-level data, such as metadata and effective settings.
- `delete:compliance_user_data` deletes chats, files, projects, project documents and code artifacts.

Her tool only reports, so the three read scopes are enough. The delete scope belongs on a key meant for removing content, and it does not cover read endpoints.